A recording-tool developer has no use for file transfers, annotations or spotlighting, and she wants to know which unused events still need placeholders in her handler class. The video-sdk/linux skill in the partner-built Zoom plugin (anthropics/knowledge-work-plugins) lists stubs that a subclass of `IZoomVideoSDKDelegate`, the event interface of the Zoom Video SDK for Linux, must implement. They include the share callbacks `onUserShareStatusChanged`, `onShareContentChanged`, `onFailedToStartShare` and `onShareSettingChanged`, the file transfer callbacks `onSendFileStatus` and `onReceiveFileStatus`, and network status and annotation callbacks. `onAudioLevelChanged`, `onSpokenLanguageChanged`, `onChatPrivilegeChanged` and `onSpotlightVideoChanged` are listed too.

```cpp
virtual void onShareSettingChanged(ZoomVideoSDKShareSetting) override {}
virtual void onSendFileStatus(IZoomVideoSDKSendFile*, const FileTransferStatus&) override {}
virtual void onAudioLevelChanged(unsigned int, bool, IZoomVideoSDKUser*) override {}
```

Many more exist for live stream, subsession and broadcast. Callbacks are added and removed between SDK versions, so the complete current list is in `zoom_video_sdk_delegate_interface.h`.